**Q: I saw Limble mentioned in the claude-for-manufacturing downtime record contract. So a live link to maintenance tickets comes built in?**

It does not. Limble is the contract's worked example of a CMMS, the system that holds maintenance tickets and history, but it is not one of the plugin's four supported connectors. It is added through the `custom-connector` skill. For that reason, the downtime record contract in Anthropic's claude-plugins-official repository treats having no live CMMS connector as the default case, not as an exception. In that default case, the maintenance fields of the record that `breakdown-diagnosis` emits are filled from exported maintenance history rather than from live tickets.